**One tool definition or four for reading and editing files?**

Letting Claude read files, replace strings, add lines and write new files takes a single tool in the Claude Messages API. The four operations are commands of that tool: `view`, `str_replace`, `insert` and `create`. Each request from Claude arrives as a `tool_use` block whose `input` states the operation in `command` and the target location in `path`. Although its name mentions only string replacement, the text editor tool that covers all of them is called `str_replace_based_edit_tool`.